**Q: We have a hook in a force-enabled Claude Code plugin and developers can edit their copy. How can I harden it if I don't care about keeping it in a plugin?**

Move the hook into the same managed settings where you set `allowManagedHooksOnly`, the key that limits execution to hooks your organization deploys. From then on, the hook is exactly as hard to edit as those managed settings. That has a limit: a developer who holds admin rights on the machine can still change them.

Check whether the hook runs a script, too. If it does, place the script on each machine in a directory that only an administrator can write to, and make sure the same restriction applies to its parent directories.